**Questions and answers: `scroll_to`, `form_input` and browser tool blocks in Anthropic's beta Messages API**

*How is a browser action recognized in the beta Messages API (`/v1/messages`)?*
It is a block from the `BetaBrowserToolUseBlock` union, with `type: "tool_use"` and `toolset_name: "browser"`. The `name` field states the action, with values such as `"read_network"`, `"find"` and `"left_click"`. The block also has an `id` string and an `input` whose shape depends on the action.

*Is `caller` always there?*
No, `caller` is optional. Its type is `BetaToolUseCaller`, and it records which party invoked the tool call: the model directly, or a server tool on its behalf.

*Which action brings a specific element into view?*
That is the job of `scroll_to`. Its `target` is a `BetaBrowserRefTarget`, an element reference obtained from a prior `read_page` or `find` result. The only other input is an optional `tab_id`, which defaults to the active tab when omitted.

```json
{
  "type": "tool_use",
  "id": "call_7",
  "name": "scroll_to",
  "toolset_name": "browser",
  "input": { "target": { "type": "ref", "ref": "ref_7" } }
}
```

*Can `scroll_to` take x and y values?*
No. Its `target` is typed as an element reference. The separate `scroll` action is the one that works at a viewport position, and its `target` must be a coordinate target.

*Which elements does `form_input` handle?*
It sets the value of four kinds of form element: input, textarea, select and checkbox.

*What value does each kind expect?*
For a checkbox, `form_input` uses a boolean. For a select, it accepts either an option value or the option text.